Three messages go out for one job in a photo-archive assistant built on Claude Opus 5.5: "started", "4,000 of 9,000 images tagged", and "done". The developer wants to label them properly in her logs.

Async tools on the Messages API supply the names. The first result of a call is the `tool_result` in the `user` message right after the call, so "started" is the first result. A late result is any later result for the same call, which covers the other two. A progress update is a late result that is also a running result, meaning a `tool_result` block with `status: "running"`. The "4,000 of 9,000" message is one. "Done" is late too, but it goes without that status, which makes it the final result that ends the call.